**An irreversible way to revoke customers' tokens**

While tidying up workspaces in your Claude organization, check whether any of them is used by an OAuth app for Linked billing, which is in beta. Archiving a workspace can't be reversed, and all OAuth tokens running in it are revoked. After even one customer has linked, the workspace to leave unarchived is the one stored in the app's `connection_token_workspace_id` setting, known as the app's default workspace.